`platform_agent_deployment_paused` and `platform_agent_deployment_unpaused` are a pair of activity types returned by the Claude API's compliance activity endpoint, `GET /v1/compliance/activities`. The first records that an agent deployment was paused on the API platform. The second records that a deployment was resumed, and its response object is `PlatformAgentDeploymentUnpaused`. Both carry a required `deployment_id`, such as "depl_01HX...", which names the deployment that was paused or resumed.